Recipe steps rarely behave like prose: "Preheat to 200°C. Grease the tin." is one step to a cook but two sentences to a splitter. The developer of a cooking assistant wants each answer tied to whole steps.

Custom content documents in the Claude API citations feature fit this case. They are best for lists, transcripts, special formatting or more granular citations. Plain text and PDF documents are chunked into sentences, but the API does no additional chunking on custom content: each text block provided is one chunk, the smallest unit Claude can cite.

```json
{
  "type": "document",
  "source": {
    "type": "content",
    "content": [
      { "type": "text", "text": "Preheat to 200°C. Grease the tin." },
      { "type": "text", "text": "Fold in the flour." }
    ]
  },
  "citations": { "enabled": true }
}
```

Citations then use block indices counted from 0, so block 0 is the first step. All active Claude models support this.